A security analyst starts a night shift with a long queue of alerts and needs to know which of them point to a real attack. Elastic Attack Discovery is built for that question: according to Elastic's listing in the Powered by Claude directory, it uses Claude to analyze alerts in a customer's environment and identify threats. Elastic calls itself "the Search AI company." It offers a unified platform for search, observability and security, built on Elasticsearch, and says this platform helps organizations turn unstructured data into real-time results. The same listing says more than half of the Fortune 500 rely on Elastic's distributed, open, cloud-ready solutions. Elastic is tagged Cybersecurity and Data and analytics in the directory.